Tool runner, the Anthropic SDK feature that runs tools when Claude calls them and manages conversation state, carries a beta label on every model. Its supported models include `claude-opus-5-6`, `claude-sonnet-5-6`, `claude-haiku-5-5` and `claude-fable-5-2`, and the label is the same for each. Changing the model in a request leaves that status untouched. In the Python SDK the runner is created under the beta namespace:

```python
runner = client.beta.messages.tool_runner(
    model="claude-opus-5-6",
    max_tokens=1024,
    tools=[calculate_sum],
    messages=[{"role": "user", "content": "What is 15 + 27?"}],
)
```

Here `client` is `anthropic.Anthropic()` and `calculate_sum` is a tool the developer has defined.